Launch a self-hosted worker for Claude Managed Agents (beta) from `/srv/agents` with no directory setting, and `/srv/agents` becomes its working directory, because the worker falls back to wherever it was started. Skills and repositories live under `/workspace` in Anthropic's cloud sandboxes, and the samples use that path too, so an agent running elsewhere needs a revised system prompt that lets Claude locate its skill files. The setting that picks the directory is `workdir` for SDK workers (`Workdir` in Go) and `--workdir` for the `ant` CLI worker.